Dele has finished an async Python function, `check_bash_command`, that inspects shell commands for his build agent. It never runs, because nothing connects it to the agent yet.

In the Claude Agent SDK for Python, such a function is a hook: a Python function the Claude Code application calls at specific points of the agent loop. He registers it through the `hooks` option of `ClaudeAgentOptions`, a dict that maps an event name to a list of `HookMatcher` objects. `HookMatcher` is imported from `claude_agent_sdk`.

```python
from claude_agent_sdk import ClaudeAgentOptions, ClaudeSDKClient, HookMatcher

async def check_bash_command(input_data, tool_use_id, context):
    return {}  # inspection logic goes here

options = ClaudeAgentOptions(
    hooks={
        "PreToolUse": [
            HookMatcher(matcher="Bash", hooks=[check_bash_command]),
        ],
    }
)

async with ClaudeSDKClient(options=options) as client:
    await client.query("Run the bash command: echo 'Hello from hooks example!'")
    async for msg in client.receive_response():
        print(msg)
```

The event is `PreToolUse`, the matcher is `"Bash"`, and the options go to `ClaudeSDKClient`.